Tenants submit repair requests through a building-management portal, and Claude Opus 4.8 sorts them by urgency. The portal's developer has been timing each call with a stopwatch decorator to guess which ones received the prioritized handling her company has a contract for.

No guessing is needed. Every such answer is in the Messages API response: the `usage` object includes `service_tier`, the tier assigned to the request. A value of `"priority"` means Priority Tier, the tier prioritized over all other requests, handled it. In Python:

```python
import anthropic

client = anthropic.Anthropic()

message = client.messages.create(
    model="claude-opus-4-8",
    max_tokens=1024,
    messages=[{"role": "user", "content": "Hello, Claude!"}],
    service_tier="auto",
)
print(message.usage.service_tier)
```

The `"auto"` in the request only permits Priority Tier when capacity is available, with fallback otherwise; the response field reports the outcome. Service tiers are a legacy feature of the Claude API, and Priority Tier requires an existing commitment, which is no longer sold.